A data engineer at a logistics firm knows her company's LLM gateway, the proxy between Claude Code and the model provider, serves several models. When she opens `/model` in Claude Code, none of them are listed.

Two causes produce this. The gateway's model names may simply not be part of Claude Code's built-in list. In that case she can enable gateway model discovery, which covers IDs containing `claude` or `anthropic`, or add the names through the model configuration variables.

The other possibility is that Claude Code is showing a `modelPicker` lineup, a configured list that replaces the built-in options. Then the gateway models have to be added to that lineup. She can edit it herself unless managed settings supply it, in which case her administrator has to add them.